Bringing customer-initiated collaborative browsing to a website takes four stages in sequence. A developer first obtains the SDK Key and SDK Secret, then builds a server that issues tokens, then adds the customer-side SDK to the site's pages, and finally provides an iframe view for agents to join through. That order is the one given for the Zoom Cobrowse SDK in the get-started guide of the Zoom plugin, a partner-built Claude plugin in the knowledge-work-plugins repository.